Kenji, a developer at a bike shop, added his own connector to Claude for the shop's repair queue. A connector is an app connected to Claude. He named it "Repair Queue (v2) – Main St. / internal!" and asked Claude for iOS to make a Home Screen widget that lists open jobs. The widget's card says it "Can't reach" the connector.

The fix for a connector that a user added is to give it a short, plain name and try again. Kenji renames it "Repairs" and retries.

He considers pointing the widget at a parts supplier's website too, but that site needs a key, and some custom Claude widgets can't use sites that need a key. Custom widgets are in beta on the Pro, Max, and Ultra plans.